Kidney filtration removes an unmodified protein of miniprotein size within hours, so its half-life depends on what is attached to it: an Fc, an albumin binder or a polymer. Format rather than amino-acid sequence therefore determines pharmacokinetics for such small binders. On that reasoning, Anthropic's binder-gauntlet back-tests page (`backtests.md`) leaves everything pharmacokinetic out of its developability comparison and predicts none of it.